**Where a saved floor layout persists**

A saved floor layout in Claude for Manufacturing rides the plant setup page, and any new task locates it without an attached file by running:

```
plant_setup.py find
```

The `daily-production-report` skill has Claude say "saved", and name the page, only once the `saved` step has confirmed it. If the artifact tools are unavailable or the page is refused, Claude is to state that the layout exists only in this task's `profile_path`, the plant profile's location, and lasts only for this task.